"Credentials and Product Access" is step 1 of the Virtual Agent 5-Minute Runbook in the Zoom plugin (partner-built folder of anthropics/knowledge-work-plugins on GitHub). It asks for three confirmations. The Zoom Virtual Agent license must be active. The campaign or entry ID must exist and must also be published. The API key and the environment must be correct, where the environment is either `us01` or `eu01`.